A customer support lead wants her team to see at a glance whether this week's headline numbers went the right or wrong way. In dashboards from the build-dashboard skill (`/build-dashboard`, in Anthropic's Data Analyst plugin, repository anthropics/knowledge-work-plugins), headline numbers sit on KPI cards, and each card can carry a change figure. The skill's CSS defines three status colors and two classes that color that figure:

```css
--positive: #28a745;
--negative: #dc3545;
--neutral: #6c757d;

.kpi-change.positive { color: var(--positive); }
.kpi-change.negative { color: var(--negative); }
```

The three variables are declared on `:root`. An element with the classes `kpi-change` and `positive` shows in #28a745, and one with `kpi-change` and `negative` shows in #dc3545. The third status color, `--neutral`, is #6c757d.